An IT administrator at an architecture firm wants to write her first rule for the Claude Office add-in and needs to know what a rule has to contain. The add-in's `access_policies` setting, documented in the claude-for-msft-365-install plugin of the anthropics/financial-services repository, is a JSON list of statements with this grammar:

```
statement   := { effect, action, resource? }
effect      := "allow" | "deny"
action      := <slug> | [ <slug>, ... ]
resource    := { type, identifiers: [identifier, ...], description? }
type        := "open_file" | "uploaded_file"
```

`effect` says whether to permit or block. `action` names one feature by its slug, a short identifier such as `skills.authoring`, or several slugs in an array. The optional `resource` limits the rule to the open document or to an attached file. Her simplest valid statement leaves it out:

```json
{ "effect": "deny", "action": ["file.upload", "skills.authoring"] }
```

If a slug is unknown to the add-in, it is skipped and reported, which keeps the setting forward-compatible.